A trip-planning chat has server-side summarizing of long conversations turned on, yet its history code dates from before that change: it pulls the reply text out of each response and saves only that string as the assistant's turn.

That habit discards something required. The feature is compaction, a Claude API beta on Fable / Mythos 5/5.1/5.2, Opus 4.6+, and Sonnet 4.6+, which summarizes earlier context when input tokens reach the trigger (default 150K). The API returns a `compaction` block, and that block must be passed back on subsequent requests. A saved text string does not contain it.

In the TypeScript SDK, the whole content array from `client.beta.messages.create` goes into the history:

```typescript
// Append full content - compaction blocks must be preserved
messages.push({ role: "assistant", content: response.content });
```

Showing travelers only the text remains fine. The stored history is where the complete `response.content` belongs.